# Code Review: A Python Inventory Script for the Plugins API

A teammate submitted this Python SDK script, which lists the plugins in a Claude Enterprise organization's own marketplaces through the Plugins API:

```python
import anthropic

client = anthropic.Anthropic()

# Print the 20 newest plugins
plugins = client.organization.plugins.list(owner_type="organization", limit=20)

for plugin in plugins:
    print(f"{plugin.id}: {plugin.name}")
```

**The namespace is right.** In Python, the SDK exposes the Plugins API under `client.organization`. No code is needed for the `anthropic-version` header, because the SDK sends it for you.

**The comment is wrong.** This loop fetches more pages automatically as needed, and in that situation `limit` sets the page size, not the total. With `limit=20`, the script keeps printing past the twentieth plugin when more exist. Either reword the comment or stop the loop after 20 items.

**Key handling is sound.** The script contains no credential and reads the Enterprise Admin API key from the `ANTHROPIC_API_KEY` environment variable. Keep it that way: the key should not be shared or committed to source control. It belongs to the organization and continues to work after its creator leaves, so a departure does not disable it.

**A caution for the planned follow-up.** The next change will compare each plugin's `content_scan.reason` field with fixed strings. Its spelling depends on a beta header. When a request sends `anthropic-beta: ce-plugins-2026-09-01`, the values use hyphens, as in `credential-exposure`; without that header, the same reason reads `credential_exposure`. Some SDK releases send the header for you, and upgrading to a release that does not send it changes the values. A comparison that accepts both spellings will keep matching across such an upgrade.